Lena administers Claude for a games studio and wants proof, model by model, that Auto mode (where a safety check blocks actions it judges risky) will survive February 16, 2027, when Claude Code's built-in safety check ends. In Claude Desktop on 3P with Google Cloud's Agent Platform, the proof is the procedure "Test Auto mode checks on one device", started at the step **Start a Code session in Auto mode** and repeated for each model that users can select.

The test passes when the diagnostic report shows a `verdict` line and doesn't show a `no_verdict` line. Lena skips any instruction about the **Server-side Auto mode checks** setting, because it has no effect with this provider. Where the test's results table says to check a gateway, she checks the proxy set with a base URL key, if one is in use.